**Python, openpyxl and Bash for headless Excel files**

Without a live Excel workbook to edit, a managed-agent session still needs some way to create a `.xlsx` file. The approach set out in Anthropic's financial-services repository is code: a short Python script using the `openpyxl` library, executed with Bash. Such a script creates the workbook and saves it:

```python
from openpyxl import Workbook

wb = Workbook()
wb.save("./out/model.xlsx")
```

Claude receives this instruction from xlsx-author, a skill in the repository's earnings-reviewer plugin.